Leaving no stored Claude Tag settings behind on a Slack workspace takes a step before the destroy, since destroying `anthropic_beta_claude_tag_slack_workspace` keeps whatever the workspace stores. Consider first whether Claude would turn on or off for the whole workspace, which this step can cause, and whether the workspace is on a restricted runner pool, where the step fails. Then apply an empty settings object, written `settings = {}`, and destroy the resource afterward. Claude Tag's API is a beta for Claude Enterprise organizations only.